The web search tool is used when a request depends on information that is current, changing, or missing from training data. For supported Claude models such as `claude-opus-5-6`, four kinds of request lead to a search. One is recent events, news or announcements. Another is current prices, rates, scores or statistics. A third covers specific organizations, people or products whose details might have changed. The last is any explicit request to search or look something up.